**The `adminconsent` URLs for Claude's Microsoft 365 connector**

The `adminconsent` URLs grant admin consent during manual setup of the Microsoft 365 connector for Claude. A Microsoft Entra administrator replaces `{your-tenant-id}` with the organization's tenant ID and visits both in a browser.

M365 MCP Client for Claude:

```
https://login.microsoftonline.com/{your-tenant-id}/adminconsent?client_id=08ad6f98-a4f8-4635-bb8d-f1a3044760f0
```

M365 MCP Server for Claude:

```
https://login.microsoftonline.com/{your-tenant-id}/adminconsent?client_id=07c030f6-5743-41b7-ba00-0a6e85f37c17
```

Each page asks the administrator to consent, on behalf of the organization, to the delegated permissions that the integration requires.